A fitness-app team wrote a loop that adds the same status-page host to every one of Claude's configurations in Slack. One target is the configuration that arrived when the team set up Claude for pager duty.

That target needs separate handling. The configurations are Claude Tag Bundles, each with a `capp_` ID, and the loop adds domain entries (rules that allow or block hosts) through the Claude Tag API, which is in beta for Claude Enterprise organizations only. Some Bundles can't be changed by the API and change only in claude.ai. The Bundle that a Claude Tag on-call setup attaches is one of them.

The loop should skip that Bundle's ID, and someone should add the host to it in claude.ai. The on-call Bundle is one member of that group, so the script shouldn't assume that every other Bundle accepts changes.